If a use case can be assembled from resources, tools and prompts, the three foundational primitives of the Model Context Protocol (MCP), it does not get a dedicated protocol feature. The payoff is a small surface area and simple implementations, while extensions like Tasks and MCP Apps capture the patterns that emerge. MCP calls this design principle "composability over specificity."